**Retention went up the same week we shipped a feature, so the review can just credit the feature, can't it? And should I be explaining every little wiggle in the other numbers too?**

The metrics-review skill in Anthropic's product-management plugin advises caution on the first point and says no to the second. It warns that correlation is not causation and tells Claude to be careful about attribution: when a metric moves, the review should acknowledge uncertainty about why. A launch in the same week does not establish the cause. As for the wiggles, the skill notes that not all metric movements matter. Small fluctuations are noise, and attention belongs on meaningful changes.